Planners using an event-staffing tool ask its agent to build a shift roster, then watch a progress bar. The developer, who built the agent on Claude Managed Agents, wants the bar replaced with a "request declined" notice and needs to know where that news shows up.

It shows up in the `session.status_idle` event. In Claude Managed Agents, a refusal ends the current turn and the session goes idle, so no further roster work happens in that turn. The interface should stop the progress bar on that event and then work out why the turn ended. If `stop_reason.type` or `stop_details.type` is `refusal`, the turn was refused. Both need checking, because either can be the only sign.

One caution applies if the agent has async tools: later idle events can repeat a refusal that was already reported.